An existing Anthropic commitment can cover Claude usage in a partner product, and paying as you go is the other option, although some credits can't be applied. These terms hold under linked billing (beta) in Tessera AI, for customers who link a Claude Platform organization that Anthropic bills directly. A subscription charged by Tessera AI, if there is one, arrives as a separate bill.